On a variety of software engineering benchmarks developed internally at Factory, Claude 3 Opus beat comparable models by a fair margin, while Claude 3 Haiku offered the most impressive mix of performance and speed in its class. Both assessments were made by Factory's CTO, Eno Reyes, and appeared in Anthropic's case study on the company. His overall verdict was that, for agentic engineering tasks, the Claude 3 model family was best-in-class.